The Bedrock-style ID for Claude Haiku 4.5 is written as follows:

```
global.anthropic.claude-haiku-4-5-20251001-v1:0
```

It tells the InvokeModel and Converse APIs on Amazon Bedrock's `bedrock-runtime` endpoint which model to run. Two similar strings name the same model elsewhere and should not be confused with it. The Claude API uses `claude-haiku-4-5-20251001`, which lacks the `global.anthropic.` prefix and the `-v1:0` suffix. The other Amazon Bedrock listing uses the shorter, undated `anthropic.claude-haiku-4-5`.